**We run services in several languages. What's the spend-cap error called in each Claude API SDK?**

Every Claude API error code gets its own class or constant, named after the code. For `enforced_spend_limit_reached`, the code for the monthly spend cap, the latest SDKs use these names:

- Python: `anthropic.EnforcedSpendLimitReachedError`
- TypeScript: `Anthropic.EnforcedSpendLimitReachedError`
- Ruby: `Anthropic::EnforcedSpendLimitReachedError`
- Java: `com.anthropic.models.EnforcedSpendLimitReachedException`
- PHP: `Anthropic\EnforcedSpendLimitReachedException`
- C#: `Anthropic.Models.AnthropicEnforcedSpendLimitReachedException`
- Go: `anthropic.ErrorCodeEnforcedSpendLimitReached`
- Rust: `ErrorCode::EnforcedSpendLimitReached`

Python, TypeScript and Ruby end the name in `Error`, while Java, PHP and C# end it in `Exception`, and C# also adds an `Anthropic` prefix. Go and Rust put `ErrorCode` at the front. Whichever you use, place its branch before the broader 429 branch, since the Messages API returns this code with a 429.